# What Belongs in the Conversation Record

A service that calls Claude Fable 5.2 through the Claude API has to store more than messages. Under preserved thinking, each `thinking` block is verified against the `system` prompt, `tools` and earlier messages that produced it, so those values are per-conversation data.

**Stored system prompt.** Render it once at the start and save the result. Requests read it from storage, which makes them immune to restarts, deploys, template changes and new client versions. The stored value is regenerated only for a new conversation, a user-invoked reset, or a post-compaction request carrying no thinking blocks.

**Values excluded from it.** The date and time, user or account line, working directory, environment, feature flags, model and client version, and instruction files that only you control vary per session or per request. Take them out of `system` and out of the opening message. State them a single time in the first user turn, or in a `role: "system"` message appended after it.

**Stored tools array.** A small fixed set is built completely before the first request, with `defer_loading: true` on tools that may not be ready, then saved as sent and replayed. A large catalogue that will mostly go unused omits tools that aren't enabled yet and gains each one, appended with `defer_loading: true`, on the turn it becomes available. In either layout, keep one or more tools non-deferred from the first request, since deferring all of them can produce a 400.

**Existing conversations.** Adopting this layout changes `system`, `tools` or the opening message, and such a change is an edit like any other. Apart from some exceptions, running conversations retain those values from their last successful request.